**Why network rules don't filter Slack messages to Claude**

A message typed to Claude in Slack arrives at Anthropic from Slack's servers, not from the network the sender is on. For that reason, two network-level controls on the Enterprise plan don't apply to what people send Claude Tag in Slack. They remain in force on claude.ai, such as when an Owner edits Claude Tag settings there. The controls in question are the Claude organization's IP allowlist and its tenant restrictions.